**Q: I want my reviewer subagent's report before Claude does anything else. How do I set that up in interactive Claude Code?**

Three steps let Claude wait for a subagent. First, turn off fork mode, which is on by default, by setting `CLAUDE_CODE_FORK_SUBAGENT` to `0`. One place to put it is `settings.json`:

```json
{
  "env": {
    "CLAUDE_CODE_FORK_SUBAGENT": "0"
  }
}
```

Second, run `claude` again from your shell, or open a new conversation if you use VS Code.

Third, ask Claude to wait whenever you need a result first, for example: "run the reviewer subagent and wait for its report". If you later want to keep working while Claude waits, press Ctrl+B in the terminal or click **Run in background** in VS Code.